Being prompted for an email recipient while setting a spending ceiling on Claude Models on Google Cloud (Anthropic managed) is expected: a limit needs one or more recipients for spend limit emails, and the Claude Console requests one when none has been added. Both checking your usage tier's cap and choosing limits below it happen on the Console's Spend limits page, at `platform.claude.com/spending/spend-limits`.